An hour is blocked on the calendar at a gardening-advice startup to decide which permissions a new management credential should carry. The meeting can be much shorter, because a Console Admin API key has no scopes to select. The two decisions are its name and its key expiration.

Someone with the admin role in the Claude Console organization signs in and follows these steps:

1. Open the Admin keys page at `platform.claude.com/keys/admin-keys`.
2. Click **Create admin key**.
3. Name the key and select a key expiration.
4. Click **Add**, then store the secret, which appears in full only once.

The key manages the Claude Console organization in which it was created. If it is created while the Safety Cases API is available to that organization, it can also read and respond to Safety Cases, and that access can't be omitted.